Halima is wiring a Python automation to a Model Context Protocol (MCP) server and stops at the provider's `storage` argument. She wonders whether a plain dictionary would do for holding tokens.

The MCP Python SDK's client credentials providers, `ClientCredentialsOAuthProvider` and `PrivateKeyJWTOAuthProvider`, authenticate programs without a user and take a storage object with four async methods: `get_tokens`, `set_tokens`, `get_client_info` and `set_client_info`. The types come from `mcp.shared.auth`. A small self-written class is enough:

```python
from mcp.shared.auth import OAuthClientInformationFull, OAuthToken


class InMemoryTokenStorage:
    def __init__(self) -> None:
        self.tokens: OAuthToken | None = None
        self.client_info: OAuthClientInformationFull | None = None

    async def get_tokens(self) -> OAuthToken | None:
        return self.tokens

    async def set_tokens(self, tokens: OAuthToken) -> None:
        self.tokens = tokens

    async def get_client_info(self) -> OAuthClientInformationFull | None:
        return self.client_info

    async def set_client_info(self, client_info: OAuthClientInformationFull) -> None:
        self.client_info = client_info
```

She passes an instance to either provider as `storage=InMemoryTokenStorage()`.